"Just multiply the old number by 1.3," someone suggests at a company that turns appliance manuals into troubleshooting answers. They are moving to Claude Fable 5, and a guard in their code trims prompts by a guessed token count.

A multiplier is unreliable here. Claude Fable 5 launched on June 9, 2026 with the tokenizer introduced with Claude Opus 4.7, under which the same text produced roughly 30% more tokens than on models before Claude Opus 4.7. The exact increase depended on the content and workload shape, so a manual full of parts tables may differ from one written in paragraphs.

The way to measure was the token counting API, called with the new model's ID so that the prompt was counted under its tokenizer:

```
model: "claude-fable-5"
```

Running real manuals through that call replaces the guess with measured figures.